The Snapchat Ads by Markifact plugin covers account management and reporting as well as ad creation. In its Claude marketplace listing, Markifact says that its Snapchat Ads MCP manages three things, namely budgets, audiences and lead forms, and that it also pulls reports. Changes are held for the user's sign-off, which the listing states this way: "Every change waits for your approval."